Push-based Claude ticket routing has one stated drawback: you need to expose a public endpoint. The approach works by having the support ticket system, such as Zendesk, send webhook events to your routing service, and the public endpoint is where those events arrive. The service then classifies each ticket's intent and routes it. The endpoint requirement is the trade-off for the approach being more web-scalable than scheduled pulling.